Location does not decide the name of a program that serves context data under the Model Context Protocol (MCP). The filesystem program that Claude Desktop launches on a user's own machine and the official Sentry program that runs on the Sentry platform both supply context to MCP clients, the connection components of an AI application. Whether local or remote, a program in this role is called an MCP server.